**`repository_owner_id`: is that just our GitHub org name?**

*Filling in the claims for a GitHub Actions federation rule in Anthropic's Admin API.*

It's an ID, and so is `repository_id`. One GitHub CLI command prints both, the repository ID first and the owner ID second:

```bash
gh api repos/OWNER/REPO --jq '.id, .owner.id'
```

Put each result in the rule's `claims` inside quotation marks, because claim values in an Admin API `match` are strings. In the Python SDK, the `match` argument of `client.beta.organization.federation.rules.create` then contains:

```python
"claims": {"repository_id": "<repo-id>", "repository_owner_id": "<owner-id>",
           "ref": "refs/heads/main", "event_name": "push"}
```

Replace the two placeholders and leave the quotes where they are. Creating the rule takes an `org:admin` OAuth token, and main needs branch protection because any job started by a push to it matches.